Five Opus models, four Sonnet models, three Fable models and one Haiku model are able to reorganize agent memory in Claude Managed Agents. They are claude-opus-5-6, claude-opus-5-5, claude-opus-5, claude-opus-4-8 and claude-opus-4-7; claude-sonnet-5-6, claude-sonnet-5-5, claude-sonnet-5 and claude-sonnet-4-6; claude-fable-5-2, claude-fable-5-1 and claude-fable-5; and claude-haiku-5-5. To pick which one runs the pipeline, set the `model` parameter when creating a dream, a research preview feature on the Claude API.